An agent stops halfway through a project, and a fresh conversation on the Claude API needs to continue it. This works when the new request sends an identical `tools` entry and the application's handler (the code that executes Claude's file requests) is connected to the store used before. Under those conditions, a Claude 4 or later model can reread what it wrote under `/memories` while working and resume from there. Saving and rereading both happen through the memory tool.